A developer for an online debate league is laying out a Zoom scene with a stage picture, a speaker and a web-based timer. He needs to set each item's position, size and layer, then remove the speaker when a turn ends.

The drawing methods in the Layers APIs of the Zoom Apps SDK (`@zoom/appssdk`) all take `x`, `y`, `width`, `height` and `zIndex`, plus one field for what is drawn. The API reference in the Zoom plugin for Claude shows:

```javascript
await zoomSdk.drawImage({ imageData: canvas.toDataURL(), x: 0, y: 0, width: 1280, height: 720, zIndex: 0 });
await zoomSdk.drawParticipant({ participantUUID: 'uuid', x: 0, y: 0, width: 640, height: 480, zIndex: 1 });
await zoomSdk.drawWebView({ webviewId: 'my-view', x: 0, y: 0, width: 400, height: 300, zIndex: 2 });

await zoomSdk.clearParticipant({ participantUUID: 'uuid' });
await zoomSdk.clearImage({ imageId: 'id' });
```

`drawImage` takes `imageData`, `drawParticipant` a `participantUUID` and `drawWebView` a `webviewId`. He removes the speaker with `clearParticipant`, while `clearImage` takes an `imageId`.